While reviewing a bracket, a senior estimator sees that one reference surface was assigned to the wrong face and that one machining step is unnecessary. He fixes both and wants the next reader to see what he changed.

Anthropic's claude-for-manufacturing plugin gives him a place for this in its geometry estimate contract, the shape that describes a part as the plant would make it. The field is `approval.note`, a string or null that records what the estimator changed or ruled on. The contract's own examples are a corrected datum and a removed operation, which match his two edits.

He makes his ruling at Gate 3, the estimator's review. Moving `approval.status` off `draft` obliges him to fill in `approval.by` and `approval.at`. The note is different: it is optional, so an estimator with nothing to record may leave it null.